**My MCP client gets no log messages at all, even though the server says it supports logging. What am I missing?**

Most likely your requests aren't asking for them. In Model Context Protocol (MCP) version `2026-07-28`, logging is opt-in for each request: the client includes `io.modelcontextprotocol/logLevel` in the `_meta` of the request for which it wants logs. When that field is absent, the server MUST NOT emit `notifications/message` (the log notification) for that request, so silence is the correct behavior. Add the field, with a recognized level such as `info`, to every request you want to watch. Even then the server is permitted, not required, to send logs. The Logging feature is deprecated as of this version, and new implementations SHOULD NOT adopt it.